**Q: I'm new to this. I logged activity on a HubSpot lead this morning, ran lead triage after lunch, and that lead was way down the list. Why would recent activity push it down?**

That's the recency penalty. The lead-triage skill in Anthropic's Small Business plugin subtracts points from a lead's composite score, which runs from 0 to 100, based on how long ago the last activity was. Activity under 24 hours ago costs 25 points, and that is the case for your lead. Activity 1–3 days ago costs 10 points, 4–7 days ago costs 5, and anything more than 7 days ago costs 0. The skill reads the date from the contact field `notes_last_updated`, which HubSpot labels "Last Activity Date."